**Calling List Telemetry Destination Workspaces with curl on the Claude API**

List Telemetry Destination Workspaces, a beta organization endpoint, is called on the Claude API at `api.anthropic.com`. The curl command below returns the first page of a telemetry destination's workspace list. `$DESTINATION_ID` holds the destination's `tdst_...` ID, and `$ANTHROPIC_API_KEY` is sent as a bearer token in the `Authorization` header.

```bash
curl https://api.anthropic.com/v1/organizations/telemetry_destinations/$DESTINATION_ID/workspaces \
    -H 'anthropic-version: 2026-10-21' \
    -H "Authorization: Bearer $ANTHROPIC_API_KEY"
```